**Three things to have ready before streaming Zoom media**

To receive live audio, video or transcripts from a Zoom meeting, a developer should first have a WebSocket client, a webhook endpoint, and an app on which the relevant Zoom feature has been turned on. The endpoint takes in the start event, and the client makes the connections that carry the media. The Zoom plugin in Anthropic's knowledge-work-plugins repository lists these three items as the prerequisites for RTMS, Zoom's Realtime Media Streams.